An asset manager who oversees dozens of apartment buildings has three questions before a quarterly meeting. Who owns a neighboring address, and what is that property like? How exposed are his holdings to a changing climate? Where are home prices heading in one city?

Cotality's listing in the Claude marketplace gives example uses of its MCP server that line up with all three. The first is looking up ownership and property characteristics for specific addresses. The second is pulling climate risk scores for a portfolio, meaning a group of properties considered together. The third is checking home price trends and forecasts for a given market. Cotality says all of this can be done in Claude, and the examples run from a single address to a portfolio to a whole market.